At a game studio, developers tinker with their own Claude Code configuration files, and now and then someone leaves a typo that makes a file invalid. The administrator, Oluwaseun, keeps chasing those typos because they can stop old transcripts from being cleaned up.

Setting the retention period in Claude Code managed settings removes that dependency. Normally Claude Code pauses its retention cleanup sweep, the background job that deletes session transcripts and other application data older than `cleanupPeriodDays`, when it can't safely determine the period. If managed settings define `cleanupPeriodDays`, the managed value pins the retention period. The sweep then runs even when a settings file in a lower-priority scope is broken or invalid.

Oluwaseun can confirm the effect in his OpenTelemetry backend: the `claude_code.retention_sweep` event (v2.1.227 or later) shows `result` as `"complete"` when the sweep ran.